**Late Surprises Compared with Early Preparation in Agent Projects**

Anthropic's forward deployed engineering (FDE) team reported in December 2026 that an enterprise can have a working agent prototype in days, while production takes much longer, especially in regulated industries. Most of the time is spent around the agent: obtaining access to the systems it reads from and writes to, getting subject matter experts to review whether its outputs are right, and securing sign-off from the risk and compliance stakeholders who own the outcome if something goes wrong.

Because stakeholder groups often differ on what the agent must do and what evidence they need before go-live, working teams tend to meet repeated setbacks as issues appear late. The FDE team names three examples: gaps in data access, a moving acceptance bar, and a first security review the week before go-live. Its repeatable playbook is meant to let teams anticipate such steps and keep momentum toward production. Two of the examples can be set beside items in its readiness checkpoint, which is run before a dedicated team is assigned.

| Issue that surfaces late | What the readiness checkpoint asks for |
|---|---|
| Gaps in data access | Read access to live production data, ideally with a way to snapshot it |
| First security review the week before go-live | A security and compliance review path identified and started early enough to run in parallel with the build |

Early data access matters in Phase 3 of the playbook, called Build, evaluate, and prove it in production. There the team builds a prototype, creates evals, hillclimbs (improves) the agent against them, sets up production, and runs the agent in production shadow mode alongside the team that does the work today. With live data available, evals can come from snapshots of live systems rather than hand-picked historical cases, and shadow mode can be reached sooner.